**ETA on a running hill-climb eval?**

Open `vN/progress.txt` in the current round's directory. Every 30 seconds the eval scaffold used by `/claude-api hillclimb` prints a status line and mirrors it to that file, in this form:

```
k/N done ... ~Ns left
```

It shows how much has completed out of the total, followed by an approximate number of seconds remaining. If you ask Claude in the session how the run is going, the loop has it answer from this same line, briefly and without narration. To confirm that a round finished, check `vN/results.jsonl` for its full row count and make sure `vN/summary.json` exists.